**Keeping one file's contents out of another's draft**

Arjun handles privacy work on several separate engagements. He wants to know where a generated document gets saved and whether notes from one engagement could be read while drafting for another.

The `pia-generation` skill, which produces Privacy Impact Assessments in the privacy-legal plugin of Anthropic's anthropics/claude-for-legal repository, sets rules for this when matter workspaces are enabled in the practice-level CLAUDE.md. It tells Claude to load the active matter's `matter.md` for matter-specific context and overrides, and to write outputs to that matter's folder:

```
~/.claude/plugins/config/claude-for-legal/privacy-legal/matters/<matter-slug>/
```

On Arjun's second concern, the instruction is never to read another matter's files unless `Cross-matter context` is `on`. These rules apply only with matter workspaces enabled; for in-house users the default is disabled, and the skill then uses practice-level context.